# Troubleshooting: `ValueError` while streaming tools with the Anthropic Python SDK

**Symptom:** A `ValueError` escapes from a streaming tool runner, created by `client.beta.messages.tool_runner(...)` (beta namespace) with `stream=True`, and the tool function never ran.

**Cause:** The tool input could not be parsed. The runner declines to call a function on such input, and the error surfaces during iteration of that turn's stream.

**Fix:** Put `try`/`except ValueError` around the `for ... in runner` loop.

---

**Symptom:** After catching the error, there seems to be no way to continue with the same runner.

**Cause:** A consumed runner cannot be iterated a second time, and the Python runner has no `params` read from which to recover the conversation.

**Fix:** Record each turn in your own message list as you iterate, and start a new runner from that list after a failure.

---

**Symptom:** The Claude API rejects the restarted runner's history.

**Likely cause:** The list holds an assistant turn that requested a tool but omits the user turn with the matching `tool_result`.

**Fix:** Record both halves of each continued tool-use turn. `runner.generate_tool_call_response()` supplies the second half.

---

**Symptom:** In a manual `client.messages.stream(...)` loop whose tools set `eager_input_streaming` (inputs stream as they are generated), a `try` around `get_final_message()` misses the error.

**Cause:** The stream iterator raises it, and only for JSON that is wholly unparseable.

**Fix:** Guard the stream itself. The error arrives before the `tool_use` block completes, leaving no `tool_use_id` to answer, so re-issue the turn with a cap on consecutive retries.